An organization that no longer wants Claude Desktop to send session and token counts to Anthropic can stop the reports from the Enterprise Admin Console. An administrator opens **Organization settings > Desktop 3P > Telemetry & updates** and turns off one setting. Afterward the **Desktop usage** page stops showing the counts, but Anthropic still holds every count and record that it stored earlier, because stopping reports doesn't delete them. The setting to turn off is the switch labeled **Report desktop usage to this organization**.